A school fundraising volunteer drafts sponsor letters, budgets and pitch outlines with Claude, then copies each one into a blank Google file so the committee can edit it. The pasting and reformatting eat up his evenings.

Claude Desktop can create the Google file for him. Version 2.16120.0, released 2026-09-29, added creating a Google Doc, Sheet or Slides deck from the new chat's Output picker. It requires a connected Google Drive, so he connects Drive first. Then he starts a new chat, opens the Output picker and chooses the format that suits the job: a Doc for the sponsor letter, a Sheet for the budget, or a Slides deck for the pitch. The same release fixed the Google pane showing "Owner unknown".